An owner, a next action and a date are the three things each open deal must have, and a deal that lacks any one of them quietly dies. That is the view of the crm-autopilot skill in Anthropic's small-business plugin, which counts bringing such deals to light as most of the value of a standing run, meaning a scheduled CRM sweep. The part of the skill built on this principle is the next-step queue.